# Troubleshooting: "I disagree with the person who decided" in the MCP project

**Situation.** You take part in the Model Context Protocol project and object to a call made by a Working Group (WG) Lead, an Interest Group (IG) Facilitator or a Maintainer.

**Where it goes.** The escalation matrix in SEP-2148 (MCP Contributor Ladder, a Final Process SEP created 2026-01-15) sends all three cases to a Core Maintainer first and to a Lead Maintainer second. The timeline is 7 business days.

**How to raise it.**

1. Document the decision itself, the options that were considered, and the points on which you disagree.
2. Take that record to the escalation authority, here a Core Maintainer, and state clearly what you are asking for.
3. Expect one of three responses: binding guidance, a request for more information, or escalation further up if needed.

**If the dispute is inside a WG or IG.** The detailed procedure for group disputes is defined in §1.5 of SEP-2149, MCP Group Governance and Charter Template, the companion proposal to SEP-2148. It includes designating a Core Maintainer without shared organizational affiliation to resolve the issue.

**If the Core Maintainers themselves disagree.** A Core Maintainer disagreement has its own row in the matrix. It goes to the Lead Maintainer, has no second escalation, and carries a timeline of 10 business days.

**If the answer is a request for more information.** This is one of the three normal outcomes. Check that your write-up covers the decision, the options and the points of disagreement, and that your ask is clear.